The starting `effort` for agentic coding depends on which Claude model runs the agent. Effort is the token-spending control, set through `output_config.effort` in the Messages API. Claude Opus 4.7 begins at `xhigh`. Claude Sonnet 5.5 begins at `medium` for well-specified tasks and moves to `high` for harder or longer ones. Claude Sonnet 4.6 begins at `medium`. In Python, the values can be kept per model ID:

```python
starting_effort = {
    "claude-opus-4-7": "xhigh",
    "claude-sonnet-5-5": "medium",  # "high" for harder or longer tasks
    "claude-sonnet-4-6": "medium",
}
```